**Q: Code review question. A colleague's pull request for a fresh Claude Enterprise MCP tunnel on the current release references only an `mcp-proxy` image. Should I approve it?**

Hold off, because that name belongs to the older version. `mcp-proxy` is the proxy image of Helm chart 2 from the research preview. In the current release the proxy image is `tunnel-gateway`, and a second image, `tunnel-client`, comes with it. Chart 2 has nothing that corresponds to `tunnel-client`, so renaming one image in an old list still leaves it one short. Anthropic's release workflow signs the Helm chart and both current images. Helm, Argo CD and Docker don't check those signatures, so ask your colleague to verify them before each install or upgrade.